SEP-1984, "Comprehensive Tool Annotations", and SEP-2417, "Model Preferences for Tools", are SEPs, meaning proposals to change the Model Context Protocol (MCP) specification. Each had Draft status as of 2026-04-20, the date of the Tool Annotations Interest Group charter. That charter lists both among the active SEPs under discussion on the group's initial agenda, a list expected to evolve.